An irrigation controller for golf courses opens valves through schema-checked function calls on Claude Sonnet 4.6. After learning that several passages of Anthropic's guidance target newer models, its developer decides to skip those passages entirely. That would drop advice the product needs.

Within the structured outputs and strict tool use (`strict: true`) material written for models later than Claude 5.5, three points still apply to Claude Mythos Preview and models numbered 5.5 or lower, including Claude Sonnet 4.6:

* Run tools only at `tool_use`, as the troubleshooting entry on missing or cut-off strict tool calls advises.
* Follow the Strict tool use warning about when to run tool calls, which covers all models.
* Be ready for the 429 error described under Schema compilation, which also covers all models.

The valve code therefore waits for `tool_use` before acting and includes handling for a 429.